**The placeholder UUID in unconfigured Claude Desktop deployments**

Local data in a third-party (3P) Claude Desktop deployment can end up under a placeholder UUID that other unconfigured deployments also use, with telemetry carrying either that placeholder or a value derived from the connection settings. This happens when two conditions meet: no organization UUID is configured, and the connection has no Anthropic sign-in. If the connection does have one, the app falls back to that sign-in's organization. The key that supplies an organization's own UUID is `deploymentOrganizationUuid`.